**Q: I'm new to custom tools. My handler has computed a number, so what do I actually hand back to Claude? Just the number?**

Hand back an object instead of the bare value. A custom tool handler in the TypeScript Claude Agent SDK returns its successful result as a `content` array of blocks, and each block declares its `type`. For a number or a sentence, use a `text` block. A unit converter handler, where `fn` is the conversion function it looked up and `args` holds the tool's input, ends like this:

```typescript
const result = fn(args.value);
return {
  content: [
    {
      type: "text",
      text: `${args.value} ${args.from_unit} = ${result.toFixed(4)} ${args.to_unit}`
    }
  ]
};
```

For 100 kilometers to miles, that text reads `100 kilometers = 62.1371 miles`. The array can also hold `image` or `resource` blocks, and a failed call adds `isError: true` next to `content`.